Someone on the Free, Pro, Max, or Ultra plan of Claude does not have to switch anything on for Claude to remember things, because the default on those four plans is on. The feature with this default is Memory, which the Claude changelog describes as working across chat and Cowork in the cloud.